Encouraging complete usage of context is a prompting technique for very long Claude tasks that span multiple context windows. It prompts Claude to finish components efficiently before moving on. Anthropic's sample prompt is:

```text
This is a very long task, so it may be beneficial to plan out your work clearly. It's
encouraged to spend your entire output context working on the task - just make sure you
don't run out of context with significant uncommitted work. Continue working
systematically until you have completed this task.
```